**Q: New to the Anthropic Go SDK. I typed `client.Dreams.Create` to make a dream and got nowhere. What's the right call?**

Two things need to change. Dreams, the resource served at /v1/dreams, are a beta service in the Anthropic Go SDK, so they sit under `client.Beta`. The creation method is also named `New`, which makes the full call `client.Beta.Dreams.New`.

```go
var params anthropic.BetaDreamNewParams
dream, err := client.Beta.Dreams.New(ctx, params)
```

The method takes a `context.Context` and an `anthropic.BetaDreamNewParams` value, shown here before its fields are set. It sends POST /v1/dreams and returns `(*anthropic.BetaDream, error)`, so you receive a pointer to the dream along with an error to check.